**Locating a Zoom meeting by what was discussed**

To find, say, a Q4 budget discussion held between March 1 and March 6, 2026, the Zoom plugin's zoom-mcp skill passes the topic as `q`, the dates as `from` and `to` written YYYY-MM-DD, and a `page_size` to the Zoom MCP server's `search_meetings` tool. The next step is to pick one meeting from what comes back and retrieve its assets.

```text
search_meetings
  q: "Q4 budget discussion"
  from: "2026-03-01"
  to: "2026-03-06"
  page_size: 20
```